Jay Martin, Marketing and Communications Manager at Montgomery County Food Bank, left a Claude Cowork session running one evening and returned to a finished donor workflow, according to the food bank's Claude customer case study. In the workflow, a first gift triggers a thank-you, a one-week survey, a three-month invitation to give monthly and a one-year anniversary note. Martin estimated that building it by hand would have taken about a day.